**Valid and invalid inputs in the mcp-builder self-check**

The mcp-builder skill's Node/TypeScript SDK v2 guide, in Anthropic's anthropics/skills repository, sets two targets for an MCP server's self-check script. The script should call read-only tools with realistic arguments, and it should check that one invalid input is rejected. According to the guide, invalid arguments must come back as a tool error the model can read, which the test asserts through `isError` being `true`:

```typescript
const invalid = await client.callTool({ name: "example_search_users", arguments: { query: "j" } });
assert.equal(invalid.isError, true, "a one-character query should be rejected");
```